A sales-assistant product built on Claude Managed Agents (beta) reaches each customer's CRM through an MCP (Model Context Protocol) server that uses OAuth. The logins expire, so the developer has sketched a scheduled job to renew each one before an agent needs it.

Vaults in Claude Managed Agents can do this renewal. A vault holds the credentials that agents authenticate with, and since May 6, 2026, vault credentials can be refreshed in the background. The support applies to credentials of this type:

```
mcp_oauth
```

Because the CRM connections are OAuth logins to an MCP server, `mcp_oauth` is the credential type to look at. By keeping them in a vault under that type, the developer can rely on background refresh in place of the planned scheduled job.